The decision to accept lower-confidence legal sources belongs to a lawyer. For that reason, thin research coverage of a final-pay, PTO, notice or WARN rule is meant to halt Claude's work: it reports the result count from the tool and asks which path to take. The choices are a broader search query, another research tool, a web search whose results carry `[web search — verify]` and should be checked against a primary source, or stopping for attorney verification. Anthropic's employment-legal plugin calls this rule "No silent supplement" in its `termination-review` skill, which bars quietly substituting web results or model knowledge.